Aisha is exposing her logistics company's internal functions to Claude and generates labels from their paths, which gives strings like `shipping.track parcel`. She wants to know whether these can be used as they are.

They can't. In the Claude Messages API, a custom tool's `name` is required, must be 1 to 128 characters long, and must match `^[a-zA-Z0-9_-]{1,128}$`. Letters, digits, underscores and hyphens fit the pattern; her dots and spaces do not. The name is how the model calls the tool and how the tool appears in `tool_use` blocks, so Aisha's code can map it back to the right function.

```json
{
  "type": "custom",
  "name": "shipping_track-parcel",
  "input_schema": { "type": "object" }
}
```

The `type` line here is optional. For a custom tool it may be `"custom"` or null, or she can leave it out.